**Q: I've been wondering whether unit checking and conversion could happen between an MCP client and server instead of inside every tool. Has anyone considered where that would live?**

Interceptors are one candidate. The Scientific Computing Interest Group of the Model Context Protocol (MCP) community names the Interceptors Working Group (WG) as a related group for this reason: interceptors are a potential implementation path for validating correctness and normalizing units between clients and servers. The word "potential" matters, since the group's charter presents this as a possible route and not as a decided design. The unit question itself sits within the interest group's scope on quantities, units and uncertainty, while the Interceptors WG is the related group for the interceptor approach.